How often the prompt cache is really hit in a Claude API workload can be measured by comparing `cache_read_input_tokens` with uncached input. The same measurement reveals the input/output balance, the share of traffic already on the batch tier, and the models, keys and workspaces that account for most spend, although key, workspace and batch-share views do not apply to Claude Enterprise. These answers come from a profile pulled through the Usage and Cost Analytics API.